**Q: A PDF that web fetch loaded fine in a fresh chat now fails with `content_too_large` in a longer conversation. What changed?**

Probably the rest of the conversation. The Claude API's web fetch tool returns `content_too_large` when a fetched PDF would push the request past the PDF page or size limits. PDFs and images already in the conversation count toward those limits, so removing some can let the fetch succeed.

The same code has a second cause: content other than text, HTML or PDF, such as a ZIP file, that the API estimates won't fit in the remaining context window. That check skips fetches from dynamic filtering, where code filters fetched content before it enters the context.

Lowering `max_content_tokens` won't shrink the PDF, since that limit truncates text content and does not apply to binary content.